**Responses that hit the token limit after a thinking migration**

If test responses from the Claude API stop at the output limit after a move from extended thinking to adaptive thinking, the request left too little room for thinking plus the answer. The sign is `stop_reason` equal to `max_tokens`. A developer can reduce thinking depth by choosing a lower `output_config.effort` level, or can allow more room by increasing the request's `max_tokens` value.